**How do I authenticate a curl call for memory version history on Claude Platform on AWS? I assumed a bearer token.**

The call is signed with AWS Signature Version 4 (SigV4) using your AWS credentials. For the beta List Memory Versions endpoint, three curl options do this: `--aws-sigv4` names the region and the `aws-external-anthropic` service, `--user` supplies the access key ID and secret access key joined by a colon, and the `x-amz-security-token` header carries the session token.

```bash
curl https://aws-external-anthropic.$AWS_REGION.api.aws/v1/memory_stores/$MEMORY_STORE_ID/memory_versions \
    -H 'anthropic-version: 2026-10-21' \
    -H 'anthropic-beta: agent-memory-2026-07-22' \
    --aws-sigv4 "aws:amz:$AWS_REGION:aws-external-anthropic" \
    --user "$AWS_ACCESS_KEY_ID:$AWS_SECRET_ACCESS_KEY" \
    -H "x-amz-security-token: $AWS_SESSION_TOKEN" \
    -H "anthropic-workspace-id: $ANTHROPIC_AWS_WORKSPACE_ID"
```

The bearer token form, `Authorization: Bearer $ANTHROPIC_API_KEY`, is how the same request authenticates on the Claude API at `api.anthropic.com`.